Following an old tutorial, a bootcamp student named Oliver tried to set up a specialized helper for writing tests in Claude Code. The tutorial showed a step-by-step setup screen opened by a slash command, but his installation had no such screen.

The tutorial described the `/agents` wizard, which Claude Code 2.1.198 removed. Subagents, the helper agents Oliver wanted to define, remain available, and there are two ways to create or manage them. The first is to ask Claude in plain language, for example by requesting a new subagent for writing tests or a change to an existing one. The second is to edit this directory directly:

```
.claude/agents/
```

Either route replaces the wizard on version 2.1.198 and later. Oliver can skip the tutorial's wizard steps and describe the subagent he wants to Claude.